**Two Workspace ID variables in the AWS Update Workspace call**

Of the three sample Update Workspace requests, for `api.anthropic.com`, Google Cloud (Anthropic managed) and Claude Platform on AWS, only the AWS request uses two separate Workspace ID variables. `$WORKSPACE_ID` goes in the URL path, and `$ANTHROPIC_AWS_WORKSPACE_ID` goes in a header:

```bash
curl https://aws-external-anthropic.$AWS_REGION.api.aws/v1/organizations/workspaces/$WORKSPACE_ID \
    -H 'Content-Type: application/json' \
    -H 'anthropic-version: 2026-10-21' \
    --aws-sigv4 "aws:amz:$AWS_REGION:aws-external-anthropic" \
    --user "$AWS_ACCESS_KEY_ID:$AWS_SECRET_ACCESS_KEY" \
    -H "x-amz-security-token: $AWS_SESSION_TOKEN" \
    -H "anthropic-workspace-id: $ANTHROPIC_AWS_WORKSPACE_ID" \
    -d '{"tags": {"env": "prod", "team": "platform"}}'
```

That extra header is named `anthropic-workspace-id`.